**When "Couldn't reconnect to your Remote Control session" is not shown**

"Couldn't reconnect to your Remote Control session" doesn't cover every failed reconnection after `claude --resume` or `claude --continue` in Claude Code. It is absent when the server reports that the previous Remote Control session, the earlier link to web or mobile, is gone. Claude Code then does one of two things: it starts a new session in its place, or it displays `Previous session is unavailable — run /remote-control to start a new one`.